**Questions and answers on the Zoom plugin's classic scopes reference**

*What is this reference?*
It is the file `partner-built/zoom-plugin/skills/oauth/references/classic-scopes.md` in the anthropics/knowledge-work-plugins repository, part of the Zoom plugin for Claude. It groups Zoom's classic OAuth scopes by category and gives each scope a description, usually followed by its associated APIs.

*Which scopes does it list for Zoom Docs?*
There are ten. Two concern deletion (`docs:delete`, `docs:delete:admin`), two concern basic file info (`docs:read:admin`, `docs:write:admin`), two concern uploads (`docs_file_uploads:write`, `docs_file_uploads:write:admin`), and four concern imports (`docs_import:read`, `docs_import:read:admin`, `docs_import:write`, `docs_import:write:admin`).

*How many Group scopes are there?*
The Group category has three. `group:read:admin` is described as "View groups", `group:write:admin` as "View and manage groups", and `group:master` as "View and manage sub account's groups".

*Does every scope come with a list of APIs?*
No. The Integration Healthcare category holds two scopes, `clinical_note:read:admin` ("Read Clinical Notes") and `clinical_note:update:admin` ("Update Clinical Notes"), and the reference lists no associated APIs under either of them.

*What does `:admin` change for reading mail?*
It changes whose content the scope reaches. With `mail:read`, an app reads the user's own mailbox content. The description of `mail:read:admin` is wider: "Read all mailboxes' content under the account, and account level settings."

*Does every scope have a plain version and an `:admin` version?*
Not in these categories. Among the Docs scopes, the delete, upload and import scopes come in pairs, while `docs:read:admin` and `docs:write:admin` appear without a plain counterpart. Both clinical note scopes end in `:admin`.